SEP-1024, a Model Context Protocol (MCP) proposal created on 2025-07-22, targets security vulnerabilities in MCP clients that offer one-click installation of local MCP servers. When it was written, the MCP specification had no explicit security requirements for client-side installation flows. Attackers could exploit that gap to execute arbitrary commands on a user's system, using crafted MCP server configurations distributed through links or social engineering. SEP-1024 is Final and kept as a historical record; the current specification governs present requirements.